A fourth-grade teacher spends her Sunday evenings drawing math pictures by hand for Monday's class. She already uses Claude and wonders whether anything made for school math would let her get those pictures without leaving the conversation.

Coteach is a plugin listed in the Claude marketplace for this kind of work. It helps K-12 math educators, meaning those who teach math from kindergarten through twelfth grade, create classroom-ready diagrams directly in Claude. Its tagline reads "Create classroom-ready K-12 math diagrams in Claude." The plugin fits her case because the diagrams are made inside Claude and are intended for classroom use. The Coteach listing offers an "Add to Claude" link, which opens in a new tab. She would then describe the visual that she needs, and Coteach would generate the math diagrams.